**What is the Coupler.io thing I saw in Claude's plugin marketplace?**

Coupler.io is a listing in the Claude plugin marketplace on claude.com. Its description reads: "Connect data from hundreds of data sources and apps to analyze it with Claude." In practice, the listing presents Coupler.io as the link between the places where your data lives and the Claude conversation where you want to examine it. The figure given for coverage is hundreds of sources and apps, without an exact count. The marketplace page has an Add to Claude button, a set of key features such as natural language access and scheduled data refreshes, and a list of four tools.